**Which models and clouds accept a fixed thinking budget?**

*Extended thinking with `budget_tokens`: what models, what platforms?*

Five models support extended thinking, the Claude Platform setting that fixes a thinking budget through `budget_tokens`:

- `claude-mythos-preview`
- `claude-haiku-4-5-20251001`
- `claude-opus-4-6`
- `claude-sonnet-4-6`
- `claude-opus-4-5-20251101`

The feature is listed as stable on each of these platforms:

- Claude API
- Amazon Bedrock, including bedrock-runtime
- Claude Platform on AWS
- Claude Models on Google Cloud, both Anthropic managed and Google managed
- Microsoft Foundry

Keep in mind that the setting is deprecated even though its platform status is stable. It's meant for earlier models, in cases where adaptive thinking isn't available.